How ready are the students, how much time is available, and what are the learning goals? These three questions should determine how an educator teaches the AI Fluency Framework. The answers guide the selection of a linear, non-linear, focused or two-loops approach, which are the four options laid out in Claude Academy's course on teaching AI Fluency.